**Porting tool-call control from Python to another SDK**

A team rewriting a Python integration with the Claude Messages API needs to find the setting that governs tool calls under its new name. The Python code passes an object whose `type` is one of four values (`auto`, `any`, `tool`, `none`), adding `name` when the type is `tool`:

```python
tool_choice={"type": "auto"}
```

In Go or C#, the parameter to look for is `ToolChoice`. In PHP or Java, it begins with a lowercase letter: `toolChoice`.